Wen is writing a small script that posts a summary whenever auto mode in Claude Code refuses one of Claude's actions. She wants the summary to say which tool was involved, what it tried to do, and why it was refused.

All of that arrives in the JSON input of a `PermissionDenied` hook, which a command hook reads from stdin. On top of the common input fields, the event supplies `tool_name`, `tool_input`, `tool_use_id`, and `reason`, the denial reason. When the denied tool is an MCP tool, the payload also carries the `mcp_server` object. A denied Bash call looks like this:

```json
{
  "session_id": "abc123",
  "transcript_path": "/Users/.../.claude/projects/.../00893aaf-19fa-41d2-8238-13269b9b3ca0.jsonl",
  "cwd": "/Users/...",
  "permission_mode": "auto",
  "hook_event_name": "PermissionDenied",
  "tool_name": "Bash",
  "tool_input": {
    "command": "rm -rf /tmp/build",
    "description": "Clean build directory"
  },
  "tool_use_id": "toolu_01ABC123...",
  "reason": "[Irreversible Local Destruction]"
}
```

Her script takes the attempted command from `tool_input` and the explanation from `reason`.